**Monthly API credits after a Claude plan refund**

Monthly API credits, which can be claimed on a Claude Max, Ultra, or Team plan, are tied to that plan. When the plan is refunded, new credits stop. The credits that you already have are treated differently: they stay usable until they expire. Those existing credits can't be refunded, so the plan refund does not convert them into money.